Losing key details once a phone call ended, and seeing critical information vanish into Slack threads throughout an organization, were problems that Kevin Jacyna ran into while working as a software engineer. He would call a person who understood an issue, get the context he needed, and then find the specifics slipping away. He and Ali Haghani had both seen information not being captured as well as it could be, and the two went on to co-found Circleback, a meeting intelligence platform built on Claude.